**There are several `ca.crt` files on my laptop from past work. Which one gives the "old fingerprint" for a Claude Enterprise MCP tunnel where we provided the server certificate, and what's it even for?**

Pick the `ca.crt` of the certificate authority (CA) that signed the `tls.crt` currently deployed. From the directory holding that file, print its SHA-256 fingerprint and record the result:

```bash
openssl x509 -in ca.crt -noout -fingerprint -sha256 | cut -d= -f2 | tr -d : | tr A-F a-f
```

The value is needed at the end of the replacement. After the tool-call test passes, an Owner looks under **Certificates** on the tunnel's page and revokes the CA with this fingerprint. Getting it right matters, because requests fail immediately on any install that uses a revoked CA.